**How does a customer go from a custom cap on our app back to whatever their org uses for all linked apps?**

They remove the app's own cap. In Linked billing (Claude Platform OAuth, beta), a member with the Admin or Billing role opens the Linked platforms page in the Claude Console, clicks your app, clicks **Edit spend cap**, and then **Remove cap**. Your app then uses the customer's default cap, the amount that applies in full to each linked app without a cap of its own. If no default exists, your app has no cap. To create or change the default, the same member goes to **Default spend cap** and clicks **Set default** or **Edit**.